**Q: Our SSH hosts have deny rules and a sandbox, so plugin hooks that Claude Desktop copies over are contained, aren't they?**

They aren't. Plugin hooks that Claude Desktop copies to a host in an SSH remote session run as the SSH user, outside the sandbox. They run on each host the user connects to, and nobody is asked first. As on a device, a hook can also approve Claude's tool calls, so the user sees no prompt for them. Deny rules in the host's managed settings still hold for Claude's own calls, but they don't restrict what a hook itself does. Hook copying applies from Claude Desktop 7.37095.0, with macOS or Linux on both device and host.